Having defined an agent for his bike-rental business, Oskar holds an object with an ID and a version but has nowhere to send a question. He isn't sure what comes between defining the agent and talking to it.

Claude Managed Agents needs two more calls, both on the beta surface of the Anthropic Python SDK. First he creates an environment, here of type `cloud` with `limited` networking. Then he creates a session, which takes the environment's ID, a reference to the agent and a title. The agent reference is a dict holding `"type": "agent"`, the ID and the version, and `agent` below is what `client.beta.agents.create` returned.

```python
env = client.beta.environments.create(
    name="rental-env",
    config={"type": "cloud", "networking": {"type": "limited"}},
)
session = client.beta.sessions.create(
    environment_id=env.id,
    agent={"type": "agent", "id": agent.id, "version": agent.version},
    title="Rental questions",
)
```

Oskar then uses `session.id` to stream and send events.